Vuetify MCP, the official hosted Model Context Protocol server for Vuetify, includes these documentation tools:

```
get_component_api_by_version
get_directive_api_by_version
get_exposed_exports
get_feature_guide
get_feature_guides
get_frequently_asked_questions
get_installation_guide
get_release_notes_by_version
```

Three of the names end in `_by_version`: the ones for component APIs, directive APIs and release notes. The server's public documentation tools work with no account.